**Q: Zoom webinar vs. meeting: max headcount and roles?**

According to the Meeting SDK webinars reference in the Zoom plugin for Claude (`partner-built/zoom-plugin` in Anthropic's knowledge-work-plugins repository), a Zoom meeting has a maximum of 100-1000 participants, while a webinar has a maximum of 500-50,000.

The role sets differ as well. People in a meeting are host, co-host or participant. People in a webinar are host, panelist or attendee. Host is the only role name the two formats share in that comparison, so code written around co-hosts and participants has to reason about panelists and attendees when it handles a webinar.